**Q: If I limit an MCP event poll to 50 results and 200 emails came in overnight, do I lose the other 150?**

The cap itself doesn't drop them. In the MCP Events extension (SEP-3415, Final, created 2026-10-05), `maxEvents` is an optional cap on how many events one `events/poll` response returns. When more are available than the cap allows, the server sends a partial batch, gives you an intermediate cursor, and sets `hasMore: true`. Poll again with that updated cursor to fetch the next batch. Leaving `maxEvents` out of the request means the server applies its own default. Skipped events are a separate signal, reported as `truncated: true`. The SEP is the accepted design, and the current MCP specification governs later changes.